`download_completed` takes `download_id` and `url`, plus optional `path` and `size_bytes`. In the Claude API's browser use tool (`browser_toolset_20260801`), it goes into `browser_state.state_changes` on the result of whichever later call is running as the file finishes:

```json
{
  "type": "download_completed",
  "download_id": "dl-1",
  "url": "https://example.com/pricing/price-list.csv",
  "path": "/home/user/downloads/price-list.csv",
  "size_bytes": 48213
}
```

Send `path` only if another tool in that environment, such as the bash tool or `file_upload`, can read the file there. Without it, `download_id` alone identifies the download.